A trivia app generates quiz questions with Claude, limits their length, and halts generation at a marker string. Its developer is leaving `client.completions.create()`, the Text Completions call that version 1.x of the `anthropic` Python SDK removes, and wants to keep both controls when switching to the Messages API.

One argument is renamed and the other is not. The length limit `max_tokens_to_sample=` is called `max_tokens=` in `client.messages.create()`. The `stop_sequences=` argument carries over unchanged, so the existing value can be copied across.

```python
message = client.messages.create(
    model="claude-opus-5-6",
    max_tokens=256,  # was max_tokens_to_sample=256
    stop_sequences=["END"],  # same as in the completions call
    messages=[{"role": "user", "content": "Write a geography question, then END."}],
)
```

The number itself stays at 256; only the keyword in front of it differs.